At period end, a TRES Finance user who needs unrealized gains, mark-to-market or impairment figures wants the Revaluation report, whose API type is `REEVALUATION`. Someone comparing on-chain data against the books across 5 layers wants Ledger Reconciliation, generated as `RECONCILIATION_LEDGER`. A user who needs asset quantities rolled forward with a safety check wants Asset Roll Forward, generated as `ASSET_ROLL_FORWARD`. These three make up the reconciliation and period-end group in tres-report-advisor, the skill in the TRES Finance plugin for Claude Code that recommends reports.